**Timed out or short on rows, one remedy**

Consider 30 eval cases at 4 repetitions each, which should give 120 rows in `vN/results.jsonl` for a round of `/claude-api hillclimb` on a Claude-powered app. Perhaps the runner hit its `timeout` partway, or perhaps it exited and the file shows only 104 rows. Either way, running the unchanged command again picks up where the run stopped and works toward the remaining 16 or however many are missing. The property that makes repetition safe is resume being idempotent at (case, rep).